**`cat $ANTHROPIC_IDENTITY_TOKEN_FILE` just gives me a wall of characters. How do I make it readable? Setup is Idira SWA plus spiffe-helper.**

That file holds a JWT-SVID, the encoded token that spiffe-helper keeps current so the Anthropic SDK can exchange it through Workload Identity Federation for Claude API access. `jq` can unpack the payload:

```bash
jq -rR 'split(".")[1] | gsub("-";"+") | gsub("_";"/") | @base64d | fromjson
 | {iss, sub, aud, lifetime: (.exp - .iat)}' "$ANTHROPIC_IDENTITY_TOKEN_FILE"
```

It prints the issuer, subject, audience and lifetime that Idira Secure Workload Access (SWA) put in the token. Run it where the workload runs: via `kubectl exec` in the application container on Kubernetes, or as the workload's user on VMs and bare metal. The file's contents are a live credential, so don't paste them into a web decoder.